Raising or lowering effort between Claude API requests at the top level always costs the messages cache, and on some models the tools and system caches too. A conversation that needs a different effort partway through can hold the top-level value fixed and append the change after the cached prefix. On a supporting model, for instance Claude Sonnet 5.6, send the beta header `mid-conversation-output-config-2026-07-01` and add a system message whose only payload is `output_config.effort`:

```
{"role": "system", "content": [], "output_config": {"effort": ...}}
```